Picture a Claude API request that contains invoice text and a JSON schema describing the fields to extract. The text in the prompt is not stored, and the JSON that Claude returns is not stored either. Only the schema is kept, in a cache, and the limit of up to 24 hours counts from the last time it was used. Covered Models are subject to restrictions. These conditions make up the qualified zero data retention (ZDR) eligibility of the structured outputs feature.